A developer at an agricultural equipment dealer lowercases IDs and strips prefixes such as `activity_` before saving Anthropic security records, so the saved values no longer match the originals.

Anthropic's mapping from Compliance API Security posture activities to the Open Cybersecurity Schema Framework (OCSF 1.6.0, an open schema for security events) leaves these values untouched. On every activity, four identifying fields are copied unchanged:

```python
event = {
    "metadata": {
        "uid": activity["id"],
        "event_code": activity["type"],
        "tenant_uid": activity["organization_uuid"],
    },
    "unmapped": {"organization_id": activity["organization_id"]},
}
```

The two organization fields are easy to swap. The UUID, such as `91012d09-e48b-438e-a489-1bebfd8fa6f9`, goes to `metadata.tenant_uid`, while the `org_`-prefixed `organization_id` goes to `unmapped.organization_id`, in the object that holds fields without an OCSF attribute. The Python above shows only these four fields. If one is absent or `null`, omit its attribute.